**Q: I'd like to tune when Claude Code compacts an idle conversation, or maybe switch that off. Those controls show up in the 2.1.299 changelog, so I have to be on 2.1.299 for them to work, right?**

No, both controls need v2.1.290 or later, even though the 2.1.299 changelog is where they are listed. Idle compaction compacts a terminal conversation of 200K+ tokens after about 54 idle minutes, before its one-hour prompt cache expires. The environment variable `CLAUDE_CODE_IDLE_COMPACT_MIN_TOKENS` changes that 200K-token minimum. To turn idle compaction off entirely, put this in settings.json:

```json
{
  "idleCompaction": false
}
```